# When instant compaction builds its session memory

The Claude Cookbook's session memory compaction recipe, published January 16, 2026, includes a Python class named `InstantCompactingChatSession` that uses the Anthropic SDK with `claude-sonnet-4-6`. Compaction means replacing a long conversation with a summary, called the session memory. Instant compaction prepares that summary proactively in the background, so it already exists when the context fills.

Every decision starts from a measurement of the context. After each assistant reply, `chat()` adds new input tokens, cached input tokens and output tokens. Tokens read from the prompt cache are included because they still count toward the context.

```python
cache_read = getattr(response.usage, "cache_read_input_tokens", 0) or 0
total_input = response.usage.input_tokens + cache_read
self.current_context_window_tokens = total_input + response.usage.output_tokens

background_status = None
if self._should_init_memory() or self._should_update_memory():
    self._trigger_background_update()
    background_status = "initializing" if self.session_memory is None else "updating"
return assistant_message, response.usage, background_status
```

Two checks follow the measurement. `_should_init_memory()` is true when no memory exists and the context has reached `min_tokens_to_init`, which defaults to 7,500 in the demo class. `_should_update_memory()` is false until a memory exists. After that, it is true when the context has grown by `min_tokens_between_updates` (default 2,000) since the last update.

When either check passes, `_trigger_background_update()` is called. It returns immediately if the previous update thread is still alive, so at most one update runs at a time. Otherwise it copies the message list with `self.messages.copy()`, notes the copy's length and the current token count, and hands all three to a new daemon `threading.Thread`.

The caller of `chat()` receives three values: the assistant's text, the usage object, and a status of `"initializing"`, `"updating"` or `None`.